**Writing IAM setup for our agents on Claude Platform on AWS. Is there a ready-made policy for self-hosted environments, and which Managed Agents features came with it?**

The managed policy is `AnthropicSelfHostedEnvironmentAccess`. It accompanied the May 29, 2026 release for Claude Platform on AWS, the offering that provides the Claude API with AWS billing and IAM authentication. New IAM actions were introduced alongside it.

That release made three Claude Managed Agents features available on the platform:

- webhooks
- multiagent orchestration
- self-hosted sandboxes, the alternative to running tool execution in Anthropic's infrastructure

If your IAM configuration predates May 29, 2026, review it against the new actions before you adopt these features.